The `apiKey` option of the `Anthropic` constructor, in the Claude API TypeScript SDK, hands the client an explicit API key. It is intended only for cases where a specific key has to be injected. Otherwise the argument-free `new Anthropic()` is the default, and it resolves credentials from the environment.

```typescript
import Anthropic from "@anthropic-ai/sdk";

const client = new Anthropic({ apiKey: "your-api-key" });
```